**Q: I'm writing a parser for Managed Agents tool results. Can I treat the output as always-present plain text, and how do I know a tool failed?**

Neither result event promises plain text. In the Claude API's Managed Agents beta, both `agent.tool_result` (built-in agent tools) and `agent.mcp_tool_result` (tools from an MCP server) have a `content` field that is optional. When present, it is an array whose items can be text blocks, image blocks, document blocks or search result blocks, so your parser should handle all four kinds and also cope with `content` being missing.

For failures, check `is_error`. That field is optional as well and can be a boolean or null, which means your code may see `true`, `false`, null or no field at all.